`check-gateway: PASS` begins the line that `cma-server check-gateway` prints when a run passes, and the command then exits with code `0`. The command tests an MCP gateway for self-hosted Claude Managed Agents using valid and invalid agent identity tokens. Before that line, it prints one line for each request sent, with the gateway's answer. A failing run explains what went wrong on a line starting with `check-gateway:` and exits with code `1`.